After a merger, a hardware-store chain owns three product-tagging services, each on a different cloud. All three coax JSON out of Claude with prompt wording and cleanup code. The architect wants one replacement and needs to know whether it is available, and settled, wherever they run.

Structured outputs fits: Claude's response follows a JSON schema that the developer supplies. The feature has stable status on each of these platforms:

- Claude API
- Amazon Bedrock
- Amazon Bedrock (bedrock-runtime)
- Claude Platform on AWS
- Claude Models on Google Cloud (Anthropic managed)
- Claude Models on Google Cloud (Google managed)
- Microsoft Foundry

The architect can match each service's platform against this list. A service on Microsoft Foundry, one on Amazon Bedrock and one on the Google managed offering all find the feature marked stable.